# Design note: where Claude Code 2.1.287 kept a person in the loop

A permission prompt is the point at which Claude Code stops and asks before acting. Four changes in version 2.1.287 (October 1, 2026) concerned when such a prompt appears and how it is shown.

**Symlinks that redirect a write.** A symlink committed to a repository can make a shell write land somewhere other than the path in the command. When such a write would land on a sensitive file or outside the working tree, 2.1.287 made Claude Code name the destination and wait for a person. The change also covered lines with a `~` target.

**Broad approvals.** A whole-tool `Bash` allow rule permits the Bash tool as a whole, and an allowing hook is a hook that approves a call. Claude Code's file tools refuse some files outright: the Anthropic profile store and the host credentials file. The release changed both kinds of approval so that a shell write to those files produced a prompt instead of running.

**Prompt order.** Waiting prompts were switched to oldest first, so that a new arrival no longer covered the prompt being read. Prompts with a countdown were the exception and still opened on top.

**Browser actions in VS Code.** The Claude in Chrome "Enabled by default" switch was widened to connect the editor's own sessions as well. Connecting did not remove the check, because those sessions still asked before browser actions.